**Describing a meeting with invitees and repeats to Claude**

A meeting always has a name, a start time and an end time, while invitees and repetition are extras. Anthropic's tutorial for Claude API agents models it that way: `title` plus the `date-time` strings `start` and `end` are required. Invitees go in an optional `attendees` array of `email` strings. Repetition goes in an optional nested `recurrence` object, written in Python below, where `frequency` has three allowed values and `count` cannot drop under 1. These fields form the `input_schema` of the `create_calendar_event` tool.

```python
"recurrence": {
    "type": "object",
    "properties": {
        "frequency": {"enum": ["daily", "weekly", "monthly"]},
        "count": {"type": "integer", "minimum": 1},
    },
}
```